Conversations in a bird-identification app share a long field guide as instructions, and the developer fears that changing how long a chat is stored will throw that guide away. Caching the system prompt at the 1-hour prompt cache duration from the first request protects it. In Anthropic's test of October 21, 2026, on Claude Fable 5.1, Claude Opus 5.5, Claude Sonnet 5.5 and Claude Haiku 5.5, such a system prompt was still read when a conversation cached at 5 minutes switched to 1 hour (12 of 12). Moving the other way lost nothing either: in a conversation cached at 1 hour, a 5-minute request read everything and wrote only its new turn (12 of 12). The test used the Messages API with no tools, adaptive thinking, `high` effort and a cache breakpoint on the system prompt.